The `Authorization` header authenticates a call to List Plugin Marketplaces in the Claude API (`GET /v1/organizations/plugin_marketplaces`), carrying the key as a bearer token:

```bash
-H "Authorization: Bearer $ANTHROPIC_API_KEY"
```

Two kinds of key are accepted. One is an Admin API key with the `read:plugins` or `read:org_audit` scope. The other is a Compliance Access Key with the `read:compliance_org_data` scope, which is accepted only while the Compliance API is enabled. The endpoint belongs to the Plugins API, which serves Claude Enterprise organizations only, not Claude Platform (Claude Console) organizations or those with HIPAA readiness enabled.